Suppose a team running Claude Platform on AWS wants to find a request in CloudTrail and also open a ticket with Anthropic about it. The two jobs call for different values from the same response. CloudTrail indexes the AWS request ID, the primary identifier, which arrives in the `x-amzn-requestid` header and is available through the SDK's raw-response accessor. The Anthropic support ticket should quote the secondary identifier, the Anthropic request ID, which arrives in the `request-id` header.